**Q: I run Claude Code with the `-p` flag from a script. How would I even know if my settings files were broken in that kind of run?**

Claude Code tells you. A `-p` run with broken settings reports messages such as these:

```
These settings files have errors
did not load, so nothing in them is in effect
These settings entries were skipped
```

Read the wording closely, because it shows how much was lost. `did not load, so nothing in them is in effect` means none of the settings in those files apply to the run. `These settings entries were skipped` refers to individual entries that Claude Code left out. Any of the three is a sign that the `-p` run isn't using your settings as you wrote them.